Attaching a low-cost helper to a strong lead model looks like a saving for a Claude app, but consuming that help costs the lead about an order of magnitude in its own tokens. Eval-driven cost searches call this pattern addition, and it does not pay. Cheap tokens reduce cost only when the cheaper model takes over the job that the strong model would otherwise have done, which is called substitution.